**`schema.safeParse(block.input)` in a hand-written TypeScript loop**

```ts
const result = schema.safeParse(block.input);
```

This call tests the parsed input of a `tool_use` block against the tool's schema. It belongs in a hand-written Claude tool loop, where application code runs tools itself, whenever a tool uses `eager_input_streaming` and so arrives without server validation. The Python counterpart is a pydantic model or explicit type checks. A failed check gets no special treatment: the loop follows the same path as for invalid JSON, which means the tool does not run.